The break-even point for Claude's 1-hour prompt cache, against the 5-minute default, sits at about 1 paused turn in 30 on Claude Sonnet 5.5 and Claude Opus 5.5, worked out from token counts. Prices put it in the same range on other models, since every current model shares the same cache-write multipliers and reads cost at most a tenth of input. The recommended threshold of 1 in 20 therefore leaves a margin. Anthropic's Claude Sonnet 5.5 test found similar costs at 1 in 20, and a 54% higher cost for the 5-minute setting at 1 in 10.